`ID`, `Name` and `Input` are the properties that C# code reads from a tool call event in Claude Managed Agents (beta). `ID` goes into replies. `Name` and `Input` go to `Approve` and `RunCustomTool`, two functions that the developer writes, with the input typed as `IReadOnlyDictionary<string, JsonElement>`. An MCP call event has a fourth property, `McpServerName`, which can be joined to `Name` so that approval logic receives a server-qualified name.

```csharp
// Custom tool call
string text = RunCustomTool(call.Name, call.Input);
// MCP tool call
bool allowed = Approve($"{mcpCall.McpServerName}/{mcpCall.Name}", mcpCall.Input);
```